Jonas on the identity team has 300 developers to bring into Claude Enterprise and no wish to invite them one at a time.

SCIM provisioning, which syncs users from the company's identity provider (IdP), does this in bulk:

1. Create or repurpose IdP groups, map them to the Claude Enterprise organization, and enable group mappings to assign seats automatically.
2. Verify that enough seats are purchased before syncing, because users without an available seat are set to "Unassigned" status.
3. Confirm that Claude Code is enabled for the organization in admin settings and, if features are scoped with custom roles or groups, that developer groups are granted access.
4. In Organization settings → Organization and access, find Directory sync (SCIM) and click "Sync." A big sync may be slow.
5. Check the same Organization and access page to confirm that users landed on the correct seat type.